**Rolling an organization Plugin back to an earlier version**

A Claude Enterprise administrator who wants members to receive a different stored version of an organization-owned Plugin, such as an earlier one, makes the change with `POST /v1/organizations/plugins/{plugin_id}`, the Plugins API endpoint called Update Plugin. The request has a lasting side effect: the served version, meaning the version members get, becomes pinned. At present neither the API nor claude.ai offers a way to remove that pin, so the call deserves some thought before it is sent.